Snyk's AI Trust Platform provides an AI Bill of Materials (AI BoM), which gives visibility into models embedded in software, and it helps measure and mitigate risks like model jailbreaking through an AI model risk registry. Socket's malicious package detection combines LLM-based code analysis with the expertise of its internal research team to identify malicious code and typosquatted packages in open-source software. Both companies have entries in Anthropic's "Powered by Claude" directory of businesses that use Claude, under Coding tools and Cybersecurity.